**I've clicked through the admin settings and can't find a form for adding a recurring job or channel memory to Claude Tag. Where is it?**

There isn't one. Neither channel memory nor individual routines (standing work that Claude Tag runs on its own, such as a Monday-morning report) is created on a settings page. You shape both by talking to Claude Tag in the Slack channel itself. For oversight, an Owner of the Claude organization can review them afterward. Memory files open from the ⋯ menu on a workspace's or a channel's page, and routines are listed on the Activity page under the Scheduled work tab.